**Q: Am I right that the Ubersuggest plugin for Claude can show who ranks for a search term and estimate how the clicks are split?**

Yes. The feature is SERP analysis, where SERP stands for search engine results page. According to the Ubersuggest plugin's Claude marketplace listing, it lets you see who ranks for a keyword, and it adds page-level metrics and an estimated click distribution. The click figures are described as an estimate, and the plugin's tool list includes a tool named `estimate_serp_clicks`. As with the plugin's other features, you ask in plain language after connecting your Ubersuggest account, and data access follows your plan limits.